A shell script has to interact with a Claude Managed Agents session, and the attach command you use by hand looks tempting. That command, `ant beta:sessions connect` in `ant` CLI version 1.32.0 or later, requires an interactive terminal whenever `--web` (its browser viewer flag) is absent. Scripted work belongs to a different pair of `ant` commands, namely `ant beta:sessions:events send` and `ant beta:sessions:events stream`.